**If my reviewer hits "deny" on a keystroke, does the whole agent run die? Do I have to restart the loop?**

No restart is needed. With the beta computer toolset in Anthropic's Python and TypeScript SDKs, a call refused by `confirm` (the approval callable you pass to your desktop driver) is answered with an error result, and the run carries on. When the denied tool is `type`, the text Claude receives is:

```text
The user did not grant permission to run 'type'. Do not retry it unless the user asks you to.
```

Your `confirm` only has to return false for that call; the message names the tool and instructs Claude not to retry.